Admins and Owners in a Claude Enterprise organization are the people who receive requests for additional usage, and they either approve or deny each one. These requests come from members whose usage has been paused because they hit their spend cap. The route starts inside the product, where the capped member is shown an in-app prompt to request more.